**Blocking a connector from code**

Closing a connector to member requests programmatically, reopening it, or ruling on a waiting request is beyond a Compliance Access Key. If the call alters something, Claude Enterprise's Activity Feed logs it in the organization of the key that made it and names that key as an `api_actor`; a no-op call leaves the feed untouched. The credential for these calls to the beta Connectors API (off limits with HIPAA readiness enabled) is an Enterprise Admin API key carrying the write scope for connector requests.